**Is (`user.id`, `created_at`) a safe unique key?**

*I walk the whole local session list weekly and upsert on that pair.*

It isn't safe, so upsert on `id`. For Compliance API local sessions, which are Claude Enterprise sessions run on users' machines, `created_at` is the UTC time of the earliest Claude API call still retained, and `updated_at` is the UTC time of the last one. Retention expires calls individually, so `created_at` moves forward whenever the oldest call ages out. Your pair would then insert the same session twice.

`updated_at` follows the most recent call and is unaffected by that aging. When the final call also passes the retention period, the session stops being returned altogether.